`/effort low` turns down effort in a Claude Code session, effort being the main control for how long Claude thinks. Claude hands you a starting point sooner at this level. It suits fast back-and-forth work in which you review each result anyway, such as brainstorming, a first sketch, or a rename across a few files. Since you steer every step in those situations, extra deliberation would change little apart from the wait.